Sessions in Owen's real-estate walkthrough app end in several ways: the host finishes the tour, a viewer is removed, or the session simply ends. He wants one moment at which to remove his listeners. The Zoom Video SDK for Web reports connection state through `connection-change`, with the states 'Connected', 'Reconnecting', 'Closed' and 'Fail'. The example in the Zoom plugin for Claude cleans up on leaving by waiting for 'Closed', the state that means disconnected from the session:

```javascript
const eventHandler = new ZoomEventHandler(client, stream);
eventHandler.init();

client.on('connection-change', (payload) => {
  if (payload.state === 'Closed') {
    eventHandler.destroy();
  }
});
```

`ZoomEventHandler` is the example's class that registers and tracks listeners, and its `destroy()` method removes each tracked one with `client.off`. Because the test is `payload.state === 'Closed'`, Owen's handlers stay registered while the state is 'Reconnecting'.